**Keeping approval prompts in Auto mode in Claude Desktop on 3P**

An administrator may want users to confirm each call to a particular bundled GitHub or Microsoft 365 tool, even when a task runs in Auto mode. In Claude Desktop 19.39161.1 or later on third-party (3P) deployments, Auto mode lets a safety classifier approve built-in write tools in a task silently, so the change should be deployed before devices update. The way to get a prompt before every call, in Auto mode or otherwise, is to give the tool the value `"ask"` in the entry's `toolPolicy`.